**Reading a raw audio buffer from Zoom's Linux SDK**

To interpret the `char*` array of raw audio correctly, code must treat its contents as signed 16-bit integers rather than single characters. Those integers are samples on one channel, taken 32000 times per second (32 kHz) at 16 bits apiece. The Zoom plugin's Linux Video SDK guide, kept in the partner-built folder of Anthropic's knowledge-work-plugins repository, gives these values under the format name PCM 16-bit mono.